A yoga instructor's nephew built her a class-description generator on the Claude API, and now she has to pay for it. She wonders whether a software vendor like Anthropic will demand a contract, a purchase order, or a bank transfer from a one-person studio.

Hers is a standard Claude API account, and Anthropic accepts major credit cards for standard accounts. She adds her card on the Billing page of the Claude Console at `platform.claude.com/spending/billing`, which is also where credits are purchased, starting at a minimum of $5 USD. All payments are in USD. Invoicing and other payment methods are something that enterprise customers can arrange, so for her studio the card is the route. Any further pricing questions go to support@anthropic.com.